# Troubleshooting: Claude Code is using the wrong terminal renderer

**Background.** Claude Code has two terminal UI renderers, selected by the `tui` setting. The value `"fullscreen"` means the alt-screen renderer, which is flicker-free and has virtualized scrollback. The value `"default"` means the classic renderer on the main screen. The key is valid in user, project, local and managed settings files, and the commands `/tui fullscreen` and `/tui default` save it for you.

```json
{
  "tui": "fullscreen"
}
```

**Symptom: you never chose a renderer.** With `tui` unset, Claude Code makes the choice itself. Run one of the `/tui` commands to state your preference.

**Symptom: `tui` is `"fullscreen"`, yet the classic renderer appears.** Look at two possible causes.

1. *An environment variable is set.* For the session, `CLAUDE_CODE_NO_FLICKER=0` or `CLAUDE_CODE_DISABLE_ALTERNATE_SCREEN=1` switches fullscreen off, and these variables take precedence over the key.
2. *You are in tmux `-CC`, or connected over SSH to Windows.* Claude Code stays on the classic renderer in those environments. Set `CLAUDE_CODE_NO_FLICKER=1` to get fullscreen.

**Symptom: `CLAUDE_CODE_NO_FLICKER=1` is set and fullscreen is still off.** Check for `CLAUDE_CODE_DISABLE_ALTERNATE_SCREEN=1`. When the two variables are both set, the result is fullscreen off.

**Symptom: `tui` is `"default"`, yet the session is fullscreen.** One explanation is `CLAUDE_CODE_NO_FLICKER=1`, which turns fullscreen on for that session whatever the key says. The other is that you opened a background session from agent view. Such sessions always run in the fullscreen renderer, and no value of `tui` changes that.